An engineering director, Hélène, is preparing a quarterly slide on how Claude Code is being adopted. All of her teams' code is on the company's self-hosted GitHub instance. She finds usage figures in the dashboard but no contribution figures, and she suspects the connection was set up wrongly.

Nothing is broken. Claude Code's contribution metrics are not supported for GitHub Enterprise Server (GHES), because they require repositories hosted on github.com. Changing the GHES connection will not make them appear.

The analytics dashboard still shows usage metrics for work done in GHES repositories, so Hélène can build her slide from those. The gap is specific to contribution metrics: GHES support, which is available for Team and Enterprise plans, includes cloud sessions, Code Review, teleport sessions and plugin marketplaces.